The lifecycle order for the Zoom Probe SDK, as the Zoom plugin's Probe SDK runbook gives it, has five stages:

1. `requestMediaDevicePermission()`
2. `requestMediaDevices()`
3. `diagnoseAudio(...)` / `diagnoseVideo(...)`
4. `startToDiagnose(jsUrl, wasmUrl, config, statsListener)`
5. `stopToDiagnose*` and `cleanup()` on exit

Confirming this order is step 3 of the runbook, which is used before deep debugging and is found in the partner-built Zoom plugin of Anthropic's knowledge-work-plugins repository.